**The `Paste the pairing code` field**

`Paste the pairing code` is the field on the Claude Tag setup page in claude.ai that accepts the one-time code Claude sent in Slack. When the code is accepted, `Connected to` and your workspace name appear, and you then click `Pair workspace`. Pairing, which only an Owner can do, links your Claude organization to Slack, and Claude Tag joins the workspace like a new member with its own profile.